**Bug write-up: the batch job that picked the wrong access token**

*Context.* A meeting-notes product uses Claude Platform OAuth for two purposes: people sign in with their Claude accounts, and business customers link their Claude organizations so that API usage bills to them. Claude Platform OAuth is a Beta Service, so its behavior can change and it might not suit production use.

*Defect.* A nightly summarization job looked up "the newest token for this workspace" in one table that held every access token. For one workspace, the newest row came from an employee's sign-in. For another, a bad join returned a neighboring customer's token.

*Why neither row can work.* An access token's billing reach comes from the connection it was issued for. The employee's token belonged to a sign-in connection, which ties one person's Claude account to the app, and such a token can't bill anyone. The neighbor's token belonged to a customer's connection, which ties a Claude organization to one of the product's user profiles. That token can bill the neighbor and no other customer.

*A second misunderstanding.* The job's author assumed that the back end bills by acting as whichever employee signed in. To bill a customer, the back end authenticates as the app's operator service account, a non-human account in the product company's own Claude organization.

*Fixes.*

1. Record the kind of connection beside every stored token, and let billing code read only customer connections.
2. Key each lookup on the customer being billed.
3. Store both of the connection's OAuth tokens under their connection: the access token from `auth.claude.com`, and the refresh token that it returns with `offline_access`.